**Got a 400 upgrading the model on an agent that lists other agents. All of them are pinned to the same inference geo, and I sent only the new model ID. Cause?**

The missing `inference_geo` is a likely cause. In Claude Managed Agents (beta), that setting in the `model` field pins where inference runs. Leaving it out of an update to a new model normally makes the agent lose its pin. When the agent lists other agents that have the same pin, the API returns a 400 error instead. Include the pin in the update, as in this Python call for an agent pinned to `"us"`:

```python
client.beta.agents.update(
    agent.id,
    version=agent.version,
    model={"id": "claude-opus-5-6", "inference_geo": "us"},
)
```

Retrieve the agent beforehand to confirm its current pin and any other settings you want to resend.